**Checklist: winding down a finished project in a Claude Platform organization**

A prototype has ended, and its workspace, people and credentials need tidying. Each step names the part of Claude Platform's Admin API, the API for organization management, that is involved.

- [ ] **Find the workspace.** Listing is one of the workspace operations documented for API use, next to create, archive and member management. All of them are at `https://platform.claude.com/docs/en/manage-claude/workspaces.md`.
- [ ] **Save the rate limits for the project's final report.** The report endpoints of the Rate Limits API return limits at the organization level and at the workspace level. They support filters, which `https://platform.claude.com/docs/en/manage-claude/rate-limits-api.md` describes along with the endpoints.
- [ ] **Review the workspace's members.** This is the member management covered on the workspaces page.
- [ ] **Review organization members, invites and keys.** The Admin API manages these three. The guide at `https://platform.claude.com/docs/en/manage-claude/admin-api.md` explains how, and it is also the place to learn Admin API authentication and usage from the SDKs or the CLI before scripting anything.
- [ ] **Review the WIF objects, if the project used them.** WIF administration deals with three kinds of object: service accounts, federation issuers and federation rules. Go through each kind, using `https://platform.claude.com/docs/en/manage-claude/wif-admin-api.md` for how they are managed.
- [ ] **Archive the workspace.** Read the description of the archive operation on the workspaces page before calling it.

Members appear twice in this list for a reason. The workspaces page treats member management for a workspace, while the Admin API guide treats the members of the organization together with invites and keys.